A pet-grooming salon's reminder service writes its texts with the Claude Messages API. It pauses briefly on every 429, but one afternoon the pauses stop helping. The status and the error `type` look the same as always, so the developer needs something finer.

That finer signal is the error code. One `type` can cover several causes, so some Claude API errors name the specific cause in `error.details.error_code`. A rate limit and the monthly spend cap both produce a 429 `rate_limit_error`, and on the Messages API the spend-cap response adds a code:

```json
{
  "type": "error",
  "error": {
    "type": "rate_limit_error",
    "message": "You have reached your API usage limits: ...",
    "details": { "error_code": "enforced_spend_limit_reached" }
  },
  "request_id": "req_018EeWyXxfu5pfWkrYcMdjWG"
}
```

The reminder service can branch on `enforced_spend_limit_reached`. Other APIs that return this 429, such as Claude Managed Agents, leave the code out, so the check does not carry over to them.